**Removed from the channel, still being notified?**

Workspace administrator Ben removes a contractor from a Slack channel. The contractor's agent had been watching that channel through a Model Context Protocol (MCP) server, and Ben asks whether messages will keep flowing to it.

The MCP Events Extension (SEP-3415, created 2026-10-05, status Final) applies authorization at three moments, in all delivery modes:

- **Subscribe time:** for an authenticated caller, the server MUST verify permission, and `Forbidden` is the error for an unauthorized subscription.
- **Delivery time:** the server SHOULD re-verify permissions periodically, and a `terminated` signal ends the subscription when access is lost.
- **Action time:** receiving an event grants no privilege.

Because re-verification is periodic, the subscription ends when the server finds that access was revoked. Any tool call the agent makes in response to an event still goes through normal MCP authorization.